# Design note: restrictive fallbacks in Claude Desktop's managed configuration

Managed configuration is the set of keys administrators deliver to Claude Desktop. Before v1.40609.0 (2026-08-27), a value the app could not read was ignored. That release reversed the rule, so an unreadable value engaged the restriction it belonged to.

- `disabledBuiltinTools`, `builtinToolPolicy`, `coworkTabEnabled`, `disableBundledSkills` and similar restriction keys fell back to their restrictive value.
- An unreadable `managedMcpServers` kept Code sessions limited to managed MCP servers.
- An unreadable `isDesktopExtensionEnabled` disabled extensions, and an unreadable `isDesktopExtensionSignatureRequired` required signed ones.
- An unrecognized tool permission became `ask` for a built-in tool or `blocked` for a plugin-delivered tool, and was reported as a configuration error.

Deprecations in that release followed a similar pattern. The names `isDxtEnabled`, `isDxtSignatureRequired`, `inferenceGatewayHeaders`, `trustBootstrapLocalExec` and `enduserAttribution` gave way to `isDesktopExtensionEnabled`, `isDesktopExtensionSignatureRequired`, `inferenceCustomHeaders`, `trustBootstrapDelivery` and `endUserAttribution`. After October 7, 2026, 12:00 PM Pacific Time, an old name falls back to its fail-closed value or default. An invalid `orgPluginSettings` entry then leaves that tool policy unavailable until rewritten.

The beta `sshHostAllowlist` key for third-party (3P) deployments also started from off. Unset, SSH sessions in the Code tab required a Claude Code managed-settings file on the device that already allowed hosts. An admin-delivered `[]` overrode even that, although self-configured installs still followed the device allowlist.

Old clients are the exception. Desktops before 1.15200.0 read only the record form of `orgPluginSettings` and do not enforce plugin tool locks when given the array form, which Setup exports began writing in this release.